**Memo: keep the advisor, or move to one model?**

To the platform team: our repository agent runs Claude Opus 5.5 at `high` effort as the executor, the model that does the work, and lets it consult Claude Fable 5.1 as an advisor. Before we renew that design, here is what Anthropic measured on its internal agentic-coding benchmark of 370 repository tasks, each graded by the repository's own tests.

Our configuration, with the released Claude Fable 5.1, scored 90.1% at $2.92 USD per attempt. The consultations took $1.55 and the executor $1.36. Claude Opus 5.5 at `high` with no advisor cost $1.38, so the advice removed almost nothing from the executor's bill.

Time is a second cost. The consultations added about one or two frontier-model calls per task, and each sat on the task's critical path, so the task waits for it.

Three single-model options bracket the pairing's score:

- Claude Fable 5.2 at `low`: 88.9% for $1.05. That is close to the 88.4% of Claude Opus 5.5 alone at `high`, for less money.
- Claude Opus 5.5 at `xhigh`: 91.1% for $4.11.
- Claude Fable 5.2 at `high`: 93.5% for $5.39, the highest score on this benchmark.

All three bullets rest on one attempt per task, whereas the pairing and Claude Opus 5.5 at `high` had five. The 1.2-point gap between the pairing and Claude Fable 5.2 at `low` therefore compares unevenly sampled runs.

I propose running Claude Fable 5.2 at `low` and at `high` on our own tasks beside the current pairing, recording solve rate, cost and elapsed time for each.